During live auctions, a vintage guitar marketplace uses Claude to answer bidders' questions, and what the developer cares about most is responsiveness and uptime. A second feature, a weekly sales digest, is one the team has decided to run on US machines only.

The Claude API's `inference_geo` parameter, supported on Claude 4.6 and later models, has a value for each case. `"global"` is the API's default: inference may run in any available geography for optimal performance and availability. That fits the bidder chat. `"us"` makes inference run only in US-based infrastructure, which fits the digest.

The digest's `POST /v1/messages` calls should include `inference_geo: "us"`. The chat calls can send `inference_geo: "global"`, or omit the parameter as long as the workspace's default is `"global"`. US-only inference costs 1.1x the standard rate across all token pricing categories, while global routing uses standard pricing.